**Whose instructions do I follow to get memory stores going on Bedrock, and what header goes on the requests?**

Follow AWS's documentation for the setup, and put the `managed-agents-2026-04-01` beta header on memory store requests. Memory stores are the Claude Managed Agents feature that lets an agent carry information across sessions, and on Amazon Bedrock they are in beta for all supported models.

Two details keep instructions for other platforms from transferring directly. The Claude API, Claude Platform on AWS, and Claude Models on Google Cloud (Anthropic managed) use `agent-memory-2026-07-22` for memory store calls, a header that you shouldn't send on Amazon Bedrock. Access also works differently: on Amazon Bedrock the agent uses memory tools that the service runs rather than a directory mounted in the sandbox.